**Credit in the Claude Console**

The Claude Console at platform.claude.com is where credit for the Claude API is added. A new Claude Platform account does not have to add any at the very start, because new accounts receive a small amount of free credit meant for testing the API. After that free amount, the developer returns to the Console and adds credit there. The Console is the same site that issues API keys, so keys and credit are handled in one place.